**Exactly which moments trigger `session.usage`?**

*I'm designing a state machine around Claude Managed Agents events and want the full list of cases in which the usage snapshot arrives. I had pencilled in "every few seconds while running".*

Cross that one out, because no timer is involved. The `session.usage` event, which carries the session's cumulative usage totals, is emitted on idle transitions, and there are two cases:

1. Immediately before the session goes idle, whatever the stop reason.
2. When a thread pauses at a session budget, the spending cap that you can set on a session.

Your state machine should treat the event as a marker of those transitions and not count on periodic updates in between. This applies to the Managed Agents beta (`managed-agents-2026-04-01`).